Wanjiru, a data engineer, sets up a brand-new machine and immediately runs a scripted job with `claude -p`, the non-interactive mode of Claude Code. The job finishes without the company's search server. A colleague on another new machine opened an interactive session and saw that MCP server appear shortly after startup.

Both outcomes are expected when `managedMcpServers`, the managed setting that provides remote servers (Claude Code v2.1.259 or later), arrives through server-managed settings. On a machine's first launch nothing is cached yet. An interactive session that starts ahead of the settings connects the provided servers as soon as the settings arrive. A `claude -p` run already under way can complete without them.

Wanjiru's script therefore can't assume the provided servers are present on a first launch. Gateway sign-in avoids the problem, because it loads the policy before the session starts.